An HTTP timeout, a TCP disconnect and a stdio process exit all close the transport beneath a Model Context Protocol (MCP) connection, and under specification version 2026-07-28 any subscription on that transport ends with it. The server can also bring a subscription to an end by tearing it down, as it might when shutting down. These two causes, together with cancellation by the client, are the ways to terminate a notification stream opened by `subscriptions/listen`.